# How to generate situating context for a chunk with the Claude API in Python

Contextual Embeddings prepend a short, Claude-written description to each RAG chunk before it is embedded. These steps follow the Claude Cookbook contextual retrieval guide of September 13, 2024. In the code, `client` is an Anthropic Python SDK client and `MODEL_NAME` holds a Claude model name.

**1. Write two prompt templates.** One wraps the whole file in `<document>` tags. The other wraps the chunk in `<chunk>` tags and asks for the context alone.

```python
DOCUMENT_CONTEXT_PROMPT = """
<document>
{doc_content}
</document>
"""

CHUNK_CONTEXT_PROMPT = """
Here is the chunk we want to situate within the whole document
<chunk>
{chunk_content}
</chunk>
Please give a short succinct context to situate this chunk within the overall document for the purposes of improving search retrieval of the chunk.
Answer only with the succinct context and nothing else.
"""
```

**2. Send both in one user message as two text blocks.** Only the document block is marked for prompt caching.

```python
def situate_context(doc: str, chunk: str) -> str:
    response = client.messages.create(
        model=MODEL_NAME,
        max_tokens=1024,
        temperature=0.0,
        messages=[
            {
                "role": "user",
                "content": [
                    {
                        "type": "text",
                        "text": DOCUMENT_CONTEXT_PROMPT.format(doc_content=doc),
                        "cache_control": {"type": "ephemeral"},
                    },
                    {
                        "type": "text",
                        "text": CHUNK_CONTEXT_PROMPT.format(chunk_content=chunk),
                    },
                ],
            }
        ],
    )
    return response
```

**3. Always pass the full file along with the chunk.** The request asks Claude to say what the chunk holds and where it belongs in the file, so both inputs are needed.

**4. Work through one document at a time.** Process all chunks of a file sequentially. The first call writes the document to the cache and costs a small premium. Later calls for the same file read it back at a discount.

**5. Prepend, then embed.** Take the text from `response.content[0].text`, place it in front of the chunk, and send the combined string to the embedding model.